`RemoteTriggerInput` is the TypeScript Agent SDK's input type for Claude Code's `RemoteTrigger` tool, which manages cloud scheduled tasks. Its `action` field picks the operation:

```typescript
type RemoteTriggerInput = {
  action:
    | "list"
    | "get"
    | "create"
    | "update"
    | "run"
    | "create_webhook_trigger"
    | "list_runs"
    | "get_run_log";
  trigger_id?: string;
  session_id?: string;
  cursor?: string;
  body?: {
    [k: string]: unknown;
  };
};
```

`get`, `update`, `run` and `list_runs` require `trigger_id`. `create`, `update` and `create_webhook_trigger` require `body`, which `run` accepts optionally. `create_webhook_trigger` needs Claude Code v2.1.225 or later; `list_runs` and `get_run_log` need v2.1.227 or later.